**Renaming servers that Claude Opus 5.6 rejects**

Characters outside ASCII letters, digits, hyphens, and underscores put a server name in the group that needs testing before a move to Claude Opus 5.6, and so does a name that isn't short. Send a request with the name; a 400 error from the API for it means the server has to be renamed. A colon is one known trigger, which is why `localhost:8080` fails. Claude Opus 5.5 accepts some of these names, so the problem may surface only after the switch. The rule concerns servers used through the MCP connector.